**mcpdo fails with `daemon_unverified`, and `mcpdo daemon stop` doesn't help. What now?**

Kill the old daemon process directly:

```bash
pkill mcpdod
```

On Windows, end it in Task Manager. The error comes from a safety check in the experimental `mcpdo` client. Before sending anything, it requires the `mcpdod` daemon to prove that it holds the daemon token, so an impostor listening on the daemon's socket or pipe receives nothing. A daemon left running from a release that predates this check fails it with `daemon_unverified`, and `mcpdo daemon stop` can't reach that daemon either. Once the process is gone, `mcpdo` starts a daemon on demand as usual.